Every morning, a veterinary clinic's receptionist retypes appointment changes into a scheduling program that only responds to mouse and keyboard. The clinic's developer wants Claude to do that work by looking at the screen and operating the program as a person would.

The computer use tool on Claude Platform is built for this. It gives Claude screenshot capabilities plus mouse and keyboard control, so Claude can interact with a desktop environment autonomously: view the screen, click a field, type a time, then check the result.

The developer declares the `computer_toolset_20260801` toolset in a Messages API request, shown here with the Python SDK. The developer's own application carries out each action that Claude requests.

```python
client = anthropic.Anthropic()

response = client.messages.create(
    model="claude-opus-5-6",
    max_tokens=1024,
    tools=[{"type": "computer_toolset_20260801"}],
    messages=[{"role": "user", "content": "Move the 9:00 appointment to 10:30."}],
)
```